Retrieve API Key is an Admin API endpoint in the Claude API's beta organization API. It returns information about a single API key in the organization, found by the ID placed in the `{api_key_id}` segment of the path. Calling it requires an Admin API key. The endpoint is intended for programmatic key management, and it never returns the key's secret value.

```
GET /v1/organizations/api_keys/{api_key_id}
```